**`POST https://api.zoom.us/v2/users` for test users**

A POST to `https://api.zoom.us/v2/users` creates a Zoom user programmatically, and the Zoom plugin's testing guide (Anthropic's knowledge-work-plugins repository) uses it to make test users. An admin account is required. The body holds `action: 'create'` and a `user_info` object with `email`, `type`, `first_name` and `last_name`, where `type: 1` is a Basic user. The access token goes in an `Authorization: Bearer` header.

```javascript
const response = await axios.post(
  'https://api.zoom.us/v2/users',
  {
    action: 'create',
    user_info: {
      email: 'testuser+1@yourcompany.com',  // Use + alias
      type: 1,  // Basic user
      first_name: 'Test',
      last_name: 'User'
    }
  },
  { headers: { 'Authorization': `Bearer ${accessToken}` }}
);
```